**Replace your own CA**, the procedure for a Claude Enterprise MCP tunnel deployed with a certificate authority (CA) and key that you supplied, follows this order:

1. Record the old CA's fingerprint.
2. Create the new CA.
3. Add it to the tunnel with an Owner.
4. Issue a server certificate from it.
5. Check the certificate, then restart or reload the proxy.
6. Move the new `ca.key` to your secrets manager.
7. Test the tunnel with a tool call.
8. Have an Owner revoke the old CA.

On Helm, deleting the old CA's Secret comes last.